The On-Call Kit's deploy-rollout reference includes a correlation row, marked unverified, about rollouts stalled between canary and full. It applies when the ramp gate, the check that lets a rollout advance a step, reads a metric that stopped emitting, as opposed to one that went red. This usually means the gate fails closed on missing data and the ramp is waiting on a signal that will never arrive. The remedy is to fix the signal or have a human explicitly decide the step, and never to treat "no data" as "healthy".